**Q: So this is odd. Yesterday I sent a design to Miro from Claude Desktop with no trouble. Today I have another design open next to my chat and I can't send it anywhere. We're on the 3P version. Did I break something?**

Possibly nothing is broken. In Claude Desktop on third-party (3P), where sending designs to other apps requires version 20.10192.0 or later, a design can't be sent while it's open beside a chat that doesn't have advanced file analysis.

To work around it, go to **Artifacts** in the sidebar, open the design there, click **Export**, and choose the app under **Send to**. That route solves only this case. Sending stays unavailable if your administrator set `artifactsConnectorsEnabled` to `false`, or if your organization is HIPAA-ready on the Enterprise Admin Console.